**Why caching stopped after a history rewrite**

A screenplay feedback tool resends a long script with every turn and relies on reuse of that repeated text. After the developer tidied the history, merging "in progress" notes and later outputs into single results, the reuse vanished and one request failed outright.

That tidy-up turns async tool calls on the Claude Messages API into ordinary calls, and it has costs. Editing `messages` this way invalidates the prompt cache from the first edited message on, so an edit near the end loses less than one near the beginning. Removing the wait tool (the async tools entry named `wait`) invalidates the cache from the start. If Claude's responses have thinking blocks, the edits can also fail the prefix check. When an error's fix names one call, apply the conversion to that call alone.